The finance assistant at a laboratory equipment supplier needs to count the orders that Chilean public buyers have sent the company, and her manager also wants to see what one particular agency has been ordering.

Both requests go to the `masnet-ordenes-de-compra` skill of the Masnet plugin for Claude. Órdenes de compra are purchase orders, and the skill looks up Mercado Público purchase orders with Masnet from two sides: the ones the company receives and the ones an agency (organismo) issues. It is meant for questions a person asks about their purchase orders, such as how many have arrived. She can ask for the company's received orders first and then for those issued by the agency her manager named.